# Worked example: limiting Claude Desktop on Linux to one claude.ai organization

An administrator wants Linux workstations running Claude Desktop (in beta on Linux) to accept sign-in from the company's claude.ai organization only. The tool for this is the `forceLoginOrgUUID` key in the Claude Desktop policy, which needs Claude Desktop v1.2581.0 or later.

She copies the organization ID from claude.ai admin settings. It is the same ID that Claude Code's `forceLoginOrgUUID` setting takes. She then writes `/etc/claude-desktop/managed-settings.json`, putting the ID in place of the placeholder:

```json
{
  "forceLoginOrgUUID": "xxxxxxxx-xxxx-xxxx-xxxx-xxxxxxxxxxxx"
}
```

This file holds the Desktop policy keys and is separate from Claude Code's managed settings file. She makes root its owner and checks the permissions on both the file and its folder, since Claude Desktop rejects the policy if any other user can write to either one.

Before deploying, she compares the ID with the admin settings a second time. A wrong value would leave her colleagues unable to use Claude Desktop, except for anyone who also belongs to an organization with that ID. The recovery would be to deploy the correct ID and ask everyone to restart the app.

One team had set up an LLM gateway on their own, through the app's third-party inference configuration. Claude Desktop ignores such self-made configurations from the first launch after this key arrives. To keep the team on its gateway, she deploys a configuration to their computers in the same Claude Desktop policy. Amazon Bedrock, Google Cloud's Agent Platform and Microsoft Foundry users need the same treatment.